The `description` field in a repository skill's `SKILL.md` frontmatter is what the model matches a request against in Claude Managed Agents (beta, `anthropic_cloud` environments only). Routing is by intent, so the user doesn't have to name the skill. The `cookbook-audit` skill in `anthropics/claude-cookbooks` is described as "Audit an Anthropic Cookbook notebook based on a rubric. Use whenever a notebook review or audit is requested." A `claude-sonnet-5-5` agent asked for a notebook audit against the cookbook style guide triggers that skill, although the request contains neither "skill" nor "cookbook-audit".